Kenji is a merchandiser for a kitchenware brand that sells in several countries through Commerce Layer. He is planning next season's displays and wants to know which items top each market, which ones shoppers buy together, and who bought a particular pan.

The Commerce Layer Metrics MCP server, a plugin in the Claude marketplace, includes tools centred on products:

```
fbt
frequently-bought-together-products
best-selling-products-by-market
customers_that_bought_a_specific_product
last-carts-with-a-specific-product-from-a-specific-market
number-of-products-per-order-by-country
```

Going by the names, `best-selling-products-by-market` matches his first question, `frequently-bought-together-products` his second, and `customers_that_bought_a_specific_product` his third. That last name uses underscores, while the other multi-word names use hyphens. `fbt` appears as a separate tool alongside `frequently-bought-together-products`. These tools are part of the set that the server exposes for interacting with the Commerce Layer Metrics API.